A brand may want to sound "Confident" without being "Arrogant", or "Approachable" without being "Casual or sloppy". These are the example pairs for a two-column table that sets each attribute beside its counter. Attributes come from the patterns that recur most consistently across sources, and evidence should support every row. Tribe AI's Brand Voice plugin for Claude Cowork, in its guideline-generation skill, calls this the "We Are / We Are Not" table and treats it as the core brand identity anchor.